A nonprofit's web coordinator, Ben, has been asked to start measuring clicks on a new donation button. He wants the change planned and built in a draft area of the tag setup, then checked.

The `gtm-tracking-implementation` skill in the HireOtto Marketing Skills plugin plans and implements requested tracking changes in Google Tag Manager (GTM). It works in an explicit, unpublished GTM workspace, so Ben names the workspace where the change belongs. The skill relies on four things: native entity tools, the existing configuration, dependency-aware validation and read-back.

In Ben's case, the donation-click tracking is planned with his current GTM configuration in view, validated with attention to dependencies, and read back after implementation. The plugin connects to GTM through Hireotto Tag Manager at tagmanager.hireotto.com.